**Q: Do I have to track which users have already seen my plugin suggestion? I don't want Claude Code nagging them each time my CLI runs.**

No tracking is needed on your side. Claude Code enforces its own limits on the install prompts triggered by the `<claude-code-hint />` tag, the stderr line that recommends an official-marketplace plugin:

- A session shows at most one prompt.
- Each plugin is prompted for once ever, whatever the user answered.
- Prompts stop once 100 plugins have been prompted for on that machine.

Since each plugin gets a single prompt, your CLI can write the tag on every invocation, still gated on `CLAUDECODE` or `CLAUDE_CODE_CHILD_SESSION`. A user who answers **No** isn't prompted for your plugin again.